**Telling a forked session from a resumed one in Claude Code hooks**

Until July 18, 2026, a Claude Code session that began as a fork presented itself to SessionStart hooks with the source `"resume"`. Version 2.1.214 gave forks a value of their own, which let a SessionStart hook distinguish that case by reading the source. The value reported for a session that starts as a fork became `"fork"`.